**We've always pruned tool results on our side whenever the context got tight. Is that still fine once we replay thinking blocks to the Claude API?**

Not whenever you like. Preserved thinking requires the history ahead of a replayed thinking block to stay unchanged, and shrinking a `tool_result` that was already sent is an edit.

Do the size control in two places. First, cap each output before it is sent for the first time. Second, hand later cleanup to server-side context editing with `clear_tool_uses_20250919`, which needs the beta `context-management-2025-06-27`.

Client-side pruning remains acceptable under two conditions that must both hold: it happens only at a declared boundary, and it is a pure function of the growing history. Anything else shows up in the diagnosis as `tool_results_rewritten`.